**Tool names in the Splice listing for Claude?**

The Splice listing on the Claude marketplace names five tools:

- `describe_a_sound`
- `create_stack`
- `prompt_to_stack`
- `share_stack`
- `download_asset`

Three of the five names refer to stacks, which are sets of complementary sounds. All five belong to the Splice MCP Server, which gives music creators discovery and ideation tools built on Splice's catalog of royalty-free samples. The listing's written description explains two capabilities by their display names: Describe a Sound (Beta), which searches the catalog through natural language, and Create, which builds stacks.